**Q: The code execution tool has 20260120 in its name, so any Go SDK version from after January 2026 should support it, right?**

No, the number in the name is not the date that the SDK added the tool. The Anthropic Go SDK (anthropic-sdk-go) added support for the `code_execution_20260120` tool in version 1.51.0, released 2026-06-18. The web fetch tool follows the same pattern: support for the 20260318 web fetch tool arrived in version 1.53.0, released 2026-06-29. Go by the SDK version number. You need 1.51.0 for `code_execution_20260120`, and 1.53.0 if you also want the 20260318 web fetch tool.